Jonas is writing a sync job at a retail company that keeps a Claude Tag setup matched to a file in version control. His design assumes that the job can add, read, change and remove each packaged setup described in the file.

In the Anthropic Python SDK, he works with Claude Tag bundles through the beta resource `client.beta.organization.claude_tag.bundles`. The method `create(**params)` sends POST /v1/organizations/claude_tag/bundles. The method `retrieve(bundle_id)` sends GET /v1/organizations/claude_tag/bundles/{bundle_id}, and `update(bundle_id, **params)` sends POST to that {bundle_id} path. These three return `BetaClaudeTagBundle`. Calling `list(**params)` sends GET /v1/organizations/claude_tag/bundles and returns `SyncPageCursor[BetaClaudeTagBundle]`.

```python
def edit_bundle(client, bundle_id, **params):
    return client.beta.organization.claude_tag.bundles.update(bundle_id, **params)
```

His design needs one change. No delete method is listed for bundles, so Jonas drops the removal step from the job.